Someone who runs a lab and wants the whole team to have Claude gained a new way to do so on Aug 27, 2026. That day, Anthropic announced that it was opening 10,000 seats for scientists, some at no charge and others at a discount, for a period of one year. These seats are offered through the Claude Team plan for scientists.